**What does "dynamic filtering" mean for Claude web search, in plain terms?**

*New here. I keep seeing the phrase and can't tell why I'd want it.*

It changes what lands in the context window, the text the model works from. Basic web search on the Claude API (`web_search_20250305`) loads every search result there, and a lot of that material can be irrelevant to the question. With dynamic filtering, which arrives in `web_search_20260209` and later versions, Claude first writes and runs code that sifts the results, and only the relevant content gets through. The benefit is lower token use on requests that search heavily. You need a Claude 4.6 or later model, such as Claude Opus 5.6, or Claude Mythos Preview.